A backend developer on a small team works inside a development container every day and wants Anthropic's command-line coding tool to be there whenever the container is built, without installing it by hand each time. She asks a colleague whether Anthropic publishes anything for that.

It does. The GitHub repository anthropics/devcontainer-features contains Dev Container Features, a format documented at containers.dev/implementors/features/, and one of those features installs the Claude Code CLI. A feature is added to a devcontainer by listing it in the `devcontainer.json` file, so she adds this entry to hers:

```json
"features": {
    "ghcr.io/anthropics/devcontainer-features/claude-code:1.0": {}
}
```

That reference points to the Claude Code CLI feature from anthropics/devcontainer-features, and the installation of the CLI is what the feature provides.